**Q: Our Claude apps gateway runs in one AWS account and Bedrock lives in another. Do I have to copy an access key over?**

No. Set `assume_role` on the Amazon Bedrock upstream and name a role, which can be in a different account from the gateway. The gateway then uses its own AWS identity only to call `sts:AssumeRole` on that role, and signs every Bedrock request from the upstream with the one-hour credentials that STS returns. No long-lived access key crosses accounts.

Two conditions apply. The gateway must run Claude Code v2.1.281 or later, and an earlier gateway refuses to start when it finds the key. The upstream also needs SigV4 source credentials: the gateway refuses to start when `assume_role` is set beside `aws_bearer_token`.